**Q: I've only built short chatbot demos so far. If I want an agent to keep working for hours, what extra pieces do I normally need, and does the Bedrock version of Claude Managed Agents take any of that off my plate?**

According to Anthropic, running an agent for hours usually means building two things: an environment to run the agent and a way to save its progress. Claude Managed Agents for Amazon Bedrock covers both, because AWS operates the service that handles the environment and the saving of progress. Anthropic announced the offering at AWS re:Invent, where it was described as being in public preview, as a way for teams to build and run agents that can work for hours at a time.